No errors appear in the logs of a comic-script feedback tool, and its developer takes that as proof that repeated prompt content is being reused. That conclusion is unsafe on the Claude API. The tool uses automatic prompt caching, the top-level `cache_control` request field, which normally puts the cache breakpoint on the last cacheable block. When the final block is not an eligible target, the system walks backward to the nearest eligible block and says nothing. When no eligible block exists, caching is skipped, and this is also silent.

The evidence is in the response's `usage` object. `cache_creation_input_tokens` counts tokens written to the cache, and `cache_read_input_tokens` counts tokens served from it. A useful standing check is an integration test that sends the same request twice and asserts `cache_read_input_tokens > 0` on the second response, which Python reads as `response.usage.cache_read_input_tokens`.